The Claude API, when Anthropic opened Claude to developers in 2023, was deliberately simple: "tokens in, tokens out." A developer sent a prompt, Claude returned a completion, and the developer built the harness and the underlying infrastructure. Anthropic's Applied AI team notes that the API grew steadily richer over the years while the contract underneath never changed. That contract is one request, one model turn, with the application deciding what happens next.